# How to get the EFS eligibility list when you run on AWS or Google Cloud

Onboarding a customer to Enterprise Frontier Safeguards (EFS) involves calls for user profiles and for the eligibility list. If your company offers EFS on Claude Platform on AWS or Claude Models on Google Cloud (Anthropic managed), you can obtain the list in either of two ways.

## Route 1: download it with the API

The download is made from a Claude Platform organization. Before you plan on this route, check that organization against two conditions:

- It is approved to offer EFS.
- It has accepted the EFS terms.

Both must hold. The table shows how different situations turn out.

| Your Claude Platform organization | API download available? |
| --- | --- |
| Approved, terms accepted | Yes |
| Approved, terms not yet accepted | No |
| Not approved to offer EFS | No |
| You have no such organization | No |

## Route 2: ask for the file

Your Anthropic account team can send you the eligibility list as a file. This covers every "No" row above, and it remains an alternative when the API route is open to you.

## Where this task fits

Getting the list is one of four areas, beyond the initial setup steps, in which these two platforms differ. The other three are using EFS in an internal organization, using one user profile for your whole application, and setting up a customer's own bucket and key. Each of those three is handled through the account team. The eligibility list is the one area of the four that also has an API route.